At the start of every Claude Code session, Omar pastes the same paragraph about how his web service protects its admin pages, hoping that the security check takes it into account.

With the security-guidance plugin for Claude Code, he writes it once. He creates `.claude/claude-security-guidance.md` in the project and describes his threat model and review checklist in plain language:

```markdown
# Security guidance for this repo

- All routes under `/admin` must call `require_role("admin")` before any database read.
- Use `crypto.timingSafeEqual` for token comparison instead of `===`.
```

The plugin's model-backed reviews, which run at the end of each turn and on commits or pushes that Claude makes, load the file as additional context alongside the built-in vulnerability checklist. The file only adds. A rule telling the reviewer to ignore a vulnerability class does not suppress those findings.